For Claude to act on a particular referral or affiliate program, it needs a link to the user's account and an indication of which program is meant. The user supplies both, by connecting a GrowSurf account and picking the program. That is how access is arranged for the GrowSurf plugin in the Claude marketplace, whose listing describes the connection as secure.